"3 (High Risk)" was the correct rating Claude gave a heavily tree-covered property, owing to significant overhang and connected canopies. A short request like "provide a fire risk score" was not used. The prompt had Claude locate the residence, analyze tree overhang, assess fire risk, identify defensible space, and assign a rating from 1 to 4 against criteria for each level, such as 25-50% roof overhang for level 3. Every step got one summary sentence, and the number came last. This detailed analysis framework for satellite images appears in the Claude Academy course on Claude with Google Cloud's Vertex AI.